A structural biologist is annotating a methionine in a designed binder and has to decide whether it counts as sitting on the surface, touching the target, or both. The developability descriptors in the Binder Gauntlet back-tests (`binder-gauntlet/backtests.md` in anthropics/life-sciences) use two separate definitions.

A residue is "exposed" when its relative accessibility is ≥ 0.20 in the binder alone, with no partner present. An "interface residue" is one that loses at least 1 Å² of accessible surface when the partner is present. She therefore measures the methionine in the free binder for the first test, and compares its surface with and without the partner for the second. The distinction matters because the chemical-liability descriptors report Met and Trp that are exposed separately from those in the interface. Accessibility is computed by Shrake–Rupley with a 1.4 Å probe.